# Reading an `fto-triage` memo from top to bottom

The `fto-triage` skill in Anthropic's claude-for-legal repository (ip-legal plugin) defines a template for the memo that Claude writes after a first look at potentially blocking patents. FTO stands for freedom to operate.

**Header and title.** The memo begins with the work-product header found under `## Outputs` in `~/.claude/plugins/config/claude-for-legal/ip-legal/CLAUDE.md`. It is marked privileged if the user's role is lawyer, while non-lawyers go through a separate non-lawyer gate. The title follows:

```markdown
# FTO Triage — First Pass (NOT AN OPINION)
```

**Disclaimer and result.** The opening paragraph says that a formal FTO opinion takes a comprehensive search, full claim construction and element-by-element infringement analysis by registered patent counsel. It states that patent infringement is strict liability and that willful infringement triples damages, and it warns that "no obvious blocking patents" does not mean the product is clear. A GREEN / YELLOW / RED triage result comes next, with one sentence of reasoning.

**The nine parts, in order:**

1. Subject
2. Search scope
3. Patents identified
4. Claim charts — first pass
5. Open questions
6. Signals (not confirmed patents)
7. Recommended next steps
8. Willfulness note
9. Citation verification

**The first two parts.** Subject records the product, the technical detail relied on, the jurisdictions in scope (make, use, sell, offer, import, per § 271) and the timing: pre-launch, near-launch or shipping. Search scope lists the databases searched, the query approach, the date window and the jurisdictions covered. It also names what was not searched, such as named-assignee sweeps, standards-essential patent (SEP) declarations, non-practicing entity (NPE) portfolios, design patents and foreign equivalents.